Mei, a freelance consultant, needs to give a client a link to her Python Claude Agent SDK agent by this afternoon. The client will call it heavily for an hour, then not at all for days, and Mei has no wish to look after a server.

Modal, tier 2 in the Claude Cookbook's "Hosting your agent" notebook, puts the same container image used for Docker behind a public HTTPS URL. It offers remote builds and scale-to-zero, and leaves her nothing to operate. It fits bursty or mostly idle traffic where a per-deploy bearer token is enough auth:

```bash
python hosting/modal/modal_app.py
```

The script prints the URL and token. The URL is public, and the token is the only thing gating it. Mei should move up to Kubernetes if she needs real multi-tenant isolation or network-level egress control, or if a platform team requires workloads on its cluster.